**Briefing: What Can an Assistant Change Through the Workable Plugin?**

**What is the plugin?** It is a Claude marketplace entry described as "Your AI assistant for Hiring and HR — inside Workable." An AI assistant is connected directly to Workable by way of the Workable MCP server, which supplies the tools (named operations) that the assistant can use.

**How broad is it?** The listing claims 40+ tools across the full hiring lifecycle. By its account, users can stay in their AI interface while they manage jobs, move candidates through pipeline stages, add reviews and comments, handle requisitions and offers, and access employee and HR data.

**Which tools create or act on candidates?** Six named tools do so:

- `create_candidate` and `create_talent_pool_candidate` carry the verb for adding someone new.
- `move_candidate` and `disqualify_candidate` name actions on an existing candidate.
- `add_comment` and `add_review` match the listing's mention of reviews and comments.

**Which tools concern departments?** There are five. `get_departments` is the retrieval tool, and the four that name a change are `create_department`, `update_department`, `delete_department` and `merge_department`.

**How do the two sets differ?** The verbs overlap only at "create." The six candidate action tools otherwise use move, disqualify and add, which fit the steps of a hiring pipeline. The department tools use update, delete and merge, along with get. Taken together, ten of the eleven tools in this briefing name an action other than retrieval, and `get_departments` is the exception.